**Zyte Web Data: an overview**

Zyte Web Data, also titled Zyte Web Data for Claude Code, is a plugin on the Claude plugin marketplace for building web scrapers. According to its listing, it turns plain-English prompts into production-ready Scrapy spiders. A spider is the program in a Scrapy project that crawls a website and extracts data from its pages, so the user describes the desired data in ordinary words and receives crawling code.

The listing presents the plugin as an end-to-end web scraping workflow powered by the Zyte API. That workflow begins with schema definition, meaning the decision about which fields to collect and in what form. It continues through site exploration, code generation and testing, and it ends with deployment.

Part of the early work is automatic. The plugin discovers the extractable fields on a target website by itself. When it analyzes target pages, it supports two kinds of content through the Zyte API: static HTML and content rendered by JavaScript.

The later work produces code. The plugin generates web-poet page objects, which hold the extraction code for pages, and pairs them with pytest test suites. It then wires everything into a standard Scrapy project, which the listing says the user can run independently.